A cell supervisor knows roughly how long each kind of machine takes to set up, and he wants quotes for new parts to use those plant figures.

The `quote-build` skill in Anthropic's Claude for Manufacturing plugin reads them from a `Machine classes` table. The table sits under `### Machining data` in the `## Plant context` block, and its columns are Machine class, Work centers, Cell, Setup hours, Tool change min and Basis.

It matters at rung 3 of the skill's hours ladder, where hours are derived from a geometry estimate. If the table is missing, setup at rung 3 cannot be taken from the plant. The skill names that gap, and then either the estimator supplies the setup or the operation falls to rung 4, first principles, the lowest of the four rungs.